**Q: New to this. Claude Opus 5.6 returns lots of `thinking` blocks with nothing in them. Can I strip them before I send the history back?**

Keep them. With Claude Opus 5.6 on the Messages API, every thinking block goes back in its original position, and that includes the empty ones. Empty is normal: by default, `thinking` blocks come back without text.

Progress updates are covered too. These are the `thinking` blocks that hold text the model produces between tool calls, so a filter that discards thinking blocks removes them along with the reasoning. When you return tool results, echo the assistant message exactly as you received it. Edited, reordered, or partly dropped thinking blocks return a 400 error.